# Decision guide: controlling images in a long Claude API conversation

On Claude models with preserved thinking (Claude Fable 5.2, Claude Mythos 5.2, Claude Fable 5.1, Claude Mythos 5.1, Opus 5.5+, Sonnet 5.5+ and Claude Haiku 5.5), a `thinking` block stays valid only while the messages before it are replayed unchanged. Removing an old image on the client is an edit. Work through these questions in order of preference.

**Can you afford to keep every image if each is smaller?**
Downscale at ingestion, before the first request that carries the image, and keep them all. This is the first choice and the only one that loses nothing.

**Does a tool generate or fetch the images?**
Return each image inside the `tool_result` of the tool that produced it. Server-side context editing can then clear old tool results with no client edit. Position matters, because an image in a plain user turn has no server-side pruning mechanism at all.

**Are the images in user turns, with a cap you cannot avoid?**
Apply a client-side cap under two conditions. What it strips must be a deterministic function of the append-only history. It must also strip down to the cap minus a headroom, so the limit is crossed once every N images instead of on each request. Be plain about the cost: every crossing remains an edit, and the reasoning after it is lost.

**Is the problem changing bytes?**
Use the Files API and reference the content by `file_id`. It suits a URL that is fetched again or an upload that is re-encoded between turns. An image costs the same tokens either way, so the Files API cannot serve as a cap.